**I'm new to Anthropic's healthcare plugin. I assume the clinical-note-extract review table puts the problem rows at the top so I see them first. Is that how it's laid out?**

No, the rows follow schema order. The clinical-note-extract skill in anthropics/healthcare has Claude render one row per schema variable, in the order the schema lists them, whether the field was populated, flagged or null. The table has five columns: variable, value, assertion, span and status. The span is the verbatim text from the note, and the assertion records things such as whether a finding is present. One row of the skill's sample table reads: variable `home_o2`, value `true`, assertion `present`, span "on 2L home O2", status `✓`. Problems are gathered separately, in a list of flags below the table.